**Key names for OTel context in MCP `_meta`?**

*Exact keys and value formats, please.*

There are three keys: `traceparent`, `tracestate` and `baggage`. Under SEP-414, the Model Context Protocol (MCP) proposal created on 2025-04-25 and now Final, these apply when OpenTelemetry (OTel) trace context is propagated through the `_meta` field, and their values follow the W3C Trace Context and W3C Baggage value formats. A `traceparent` entry looks like this:

```json
"_meta": {
  "traceparent": "00-0af7651916cd43dd8448eb211c80319c-00f067aa0ba902b7-01"
}
```

The three names are written without a DNS prefix. SEP-414 records the design as accepted, so the current MCP specification has the final word on requirements.